**Q: I'm not an admin, but I figure I can just grab the Claude app for Slack and sign in on my own. Is that how it works?**

A: Not on your own, because an admin step comes first. Claude in Slack became available on October 1, 2025 through the Slack Marketplace, for teams on paid Slack plans. Anthropic's launch announcement says that workspace administrators control organization-wide app approval and must approve the Claude app before individual users can authenticate. After your administrator has approved it, you sign in with your existing Claude account, and Claude in Slack keeps the same security standards and privacy settings as that account.